A label like "Ticket triage" in an agent's `nickname` claim must not decide what the agent may do. The pair of `iss` and `sub` is the agent's identity. Trusting the issuer alone opens your MCP server to all agents in that organization, so give customers a way to set a single policy or to restrict by `workspace` or `agent_id`. Enforcing that policy per request is the caller check for workload authorization grants, the beta JWTs (by request) of Claude Managed Agents.